Most open-source projects come with no service-level agreement, and open source makes up the bulk of most software supply chains. For that reason Anthropic's "Zero Trust for AI Agents" guide advises checking the security health of each dependency that agent infrastructure loads. One automated way to do so rates packages on signals such as maintainer activity, signed releases, fuzzing coverage and branch protection, works within CI (continuous integration), and helps reveal unmaintained packages. That tool is OpenSSF Scorecard.